**Q: Will clinical-note-extract decide trial eligibility for me, or settle it when two notes give different values?**

Neither. The `failure-modes.md` file of Anthropic's clinical-note-extract skill, in the anthropics/healthcare repository, lists both among the things the skill does not solve. Reasoning over the extracted values is a downstream skill's job, and the file names causality, temporality across notes and eligibility logic as examples of such reasoning. Cross-note reconciliation is also out of scope: when two notes disagree about a value, the caller reconciles them. The skill's own output is one structured record per note, with each value tied to the verbatim text it came from.